`prefix_mismatch_behavior: "error"` carries one firm production restriction on the Claude API: never enable it while a cause of prefix mismatches has been measured but not fixed. On models with preserved thinking, such as Claude Mythos 5.1, a prefix mismatch arises when the `system` prompt, `tools` or earlier messages differ from what a replayed thinking block was produced under. The `"error"` value fails those requests, so a known remaining cause would fail live traffic. `"drop_block"` is the stopgap that keeps serving.